**Annotated build script: installing Python, Rust, Ruby and PHP clients in CI**

This continuous-integration step prepares four jobs that call Claude Models on Google Cloud (Anthropic managed), the Claude API operated by Anthropic and reached through a Google Cloud project. All four clients are in beta.

```bash
pip install -U "anthropic[google_cloud]"
cargo add anthropic --features google-cloud
gem install anthropic googleauth
composer require anthropic-ai/sdk google/auth
```

**Lines 1 and 2** switch on an option of the main `anthropic` package. The spelling changes between ecosystems: an underscore in Python's `google_cloud`, a hyphen in Rust's `google-cloud`. Python then writes `from anthropic import AnthropicGoogleCloud` and calls `AnthropicGoogleCloud()`. Rust calls `anthropic::platforms::google_cloud::Client::from_env()?`.

**Lines 3 and 4** install a Google authentication library next to the SDK. Ruby pairs the SDK with the `googleauth` gem and builds its client with `Anthropic::GoogleCloudClient.new`. PHP pairs it with `google/auth`, declares `use Anthropic\GoogleCloud\Client;` and calls `new Client()`.

**Versions.** The latest release of each SDK is the right target. An upgrade carries one risk: the newest major versions send API version `2026-10-21`, and that version rejects some requests that older code sends. Run each job's tests whenever a major version changes.

**After installation.** A constructed client accepts the calls that `Anthropic()` accepts, including `client.messages.create(...)` and `client.beta.sessions.*`, subject to this platform's per-feature limits. A fifth job in the pipeline uses the `ant` CLI, and it has no constructor line because the CLI has no client to build.